**Q: My understanding is that Claude for Financial Advisors can catch it when a client's estate plan doesn't line up with how the accounts are actually titled. Have I got that right?**

A: You have. The Claude for Financial Advisors plugin includes a skill, meaning a workflow for one specific advisor task, called Estate and tax brief. It checks a client's estate plan against actual account titling and beneficiaries. The same skill looks back at the prior year's taxes, and it can create follow-up tasks in the CRM. Its purpose is to bring mismatches to the surface so that the advisor can review them.